A parking-management software vendor is moving its attendant-support chat on Claude Sonnet 5.5 from the Claude API to a cloud provider. The team asks whether rules about replaying Claude's reasoning with unchanged history follow them there.

They should plan on it. Prefix checks compare returned thinking blocks with the `system`, `tools`, and messages before them. Besides the Claude API, they are listed as stable on:

- Amazon Bedrock
- Amazon Bedrock (bedrock-runtime)
- Claude Platform on AWS
- Claude Models on Google Cloud (Anthropic managed)
- Claude Models on Google Cloud (Google managed)
- Microsoft Foundry

Claude Sonnet 5.5 is a model with a possible 400 error on a failed check. On Amazon Bedrock and on Claude Models on Google Cloud (Google managed), that error applies to AWS accounts or Google Cloud projects that first used Claude there on or after August 31, 2026. Append-only code doesn't cause prefix check failures.